The highest per-token rates in Anthropic's Claude model price list, $15 per million input tokens and $75 per million output tokens, belong to Claude Opus 4 and Claude Opus 4.1. Reading a cached prompt prefix on these two models is listed at $1.50 per million tokens. Writing to the prompt cache is $18.75 per million for the 5-minute cache and $30 per million for the 1-hour cache. Apart from certain cloud platforms, both models have been retired.